To move an existing PostgreSQL extension such as the pg_trgm trigram extension over to MySQL, a user of the VillageSQL Skills plugin for Claude states the port in a prompt:

```
/vsql-extension-builder Port the pg_trgm trigram extension from PostgreSQL to MySQL
```

A request like this one switches on the PostgreSQL porting guide, and a walk through the adaptation follows. Both the guide and the walkthrough come from the plugin's `vsql-extension-builder` skill.